Cloud sessions of Claude Code fall outside both session families in Anthropic's Compliance API. The local session endpoints do not return them, and neither do the remote ones, unless the session belongs to a project in the new projects experience, where coverage is in beta. The same rule carries over to Claude Code cloud scheduled tasks, because each run is itself a Claude Code cloud session. Such runs usually are not returned, though a run belonging to a project in the new projects experience can be; the filter relevant to that case is `project_ids[]`.